Six categories are used to sort risks in Anthropic's Operations plugin. A budget overrun counts as Financial, an audit finding as Compliance, a staffing gap as Operational, a market change as Strategic, a matter of public perception as Reputational, and an access control failure as Security. This six-way grouping comes from the plugin's risk-assessment skill, defined in `operations/skills/risk-assessment/SKILL.md` in anthropics/knowledge-work-plugins.